Marcus is writing a change ticket for connecting Claude for Education to his college's Canvas LMS, and the template asks him to list the work in sequence. The connection is called the Claude LTI, an LTI 1.3 integration, and administrators set it up in three stages.

First, create a Claude LTI Developer Key in Canvas. Second, install the Claude LTI as an app in Canvas. Third, turn on the Canvas integration in Claude for Education organization settings.

The order follows from what each stage needs. The app installation asks for the Client ID generated for the developer key. The last stage asks for that Client ID again, along with the Canvas Domain and a Deployment ID that is found in the installed app's settings in Canvas.